**My executor returns the string `"OK"` for every action that succeeds. Clicks are fine, tab actions aren't. What's special about them?**

The Claude API writes those results for you. In the browser use tool (`browser_toolset_20260801`), a successful `new_tab`, `switch_tab`, `close_tab` or `list_tabs` result is rendered from a `browser_state` block, your structured tab report. The `content` must be exactly that one block, with no text or image added, or the request returns `invalid_request_error`. A `switch_tab` result's `content` looks like this:

```json
[
  {
    "type": "browser_state",
    "tabs": [
      { "tab_id": "tab-1", "title": "Documentation", "url": "https://example.com/docs" },
      { "tab_id": "tab-2", "title": "Pricing", "url": "https://example.com/pricing", "active": true }
    ]
  }
]
```

`new_tab` has one more requirement: exactly one `tab_opened` state change, matching the active tab.